"Ask your admin to check Claude's installation" is a card that Claude Desktop users can get when the programs preinstalled on a Linux SSH host don't meet a required condition. Those programs, the remote server and Claude Code, live in `/usr/libexec/claude-desktop-ssh`, and the conditions cover owner and mode, kind of file, name and file system. Claude Desktop doesn't find every fault, so administrators must check each condition for that folder themselves.